During a code review at a property-management firm, Aisha notices that a colleague's cleanup job reads a field called `id` after removing an agent's saved memories through the Claude API. The reply seems to contain the same identifier twice, and she wonders which copy the job ought to read.

The reply is the `BetaManagedAgentsDeletedMemoryStore` object returned by the beta endpoint `DELETE /v1/memory_stores/{memory_store_id}`:

```json
{
  "id": "id",
  "memory_store_id": "memory_store_id",
  "type": "memory_store_deleted"
}
```

Both `id` and `memory_store_id` are strings holding the ID of the deleted memory store, a `memstore_...` identifier. The difference is that `id` is deprecated, and `memory_store_id` should be used instead. Aisha's review comment can ask for a one-word change, from `id` to `memory_store_id`. Whichever field is read, the store and all its memories and versions are no longer retrievable once it has been deleted.